**Got a `success` result with `is_error: true`. Bug?**

Not necessarily. The TypeScript Agent SDK can deliver a `success` result message with `is_error: true` when one of the entries in its `permission_denials` array has the `auto_mode_unchecked` field. That field, available from Agent SDK v0.3.337, marks a tool call that auto mode denied without a verdict from its safety check. Inspect the denial entries for it to see whether this explains your result.

If you want `is_error` to stay false in this situation, set the environment variable `CLAUDE_CODE_DISABLE_UNCHECKED_ACTIONS_ERROR` to `1`:

```bash
export CLAUDE_CODE_DISABLE_UNCHECKED_ACTIONS_ERROR=1
```